A reviewer reading a Claude Tag transcript may find messages that no person typed, such as another bot's Slack post or a message from a different Claude session. These can reach the session outside any person's turn. In the Compliance API remote session transcript (Claude Enterprise only), most of them carry the `user` role, and the field to check for the route of arrival, plus the sender when recorded, is the message's `delivery` object.